Reporting season has arrived, and a sell-side analyst has four companies announcing results in one week. After each one she has to go through the call and the filings, refresh her numbers and get a first version of a note on paper.

That sequence is what the `earnings-reviewer` template in Anthropic's anthropics/financial-services repository performs. It sits in the equity-research vertical and goes from an earnings call and filings to a model update and then a note draft. As a Claude Managed Agent, it is directed by a steering event, an instruction sent to its session, naming the company and the period:

```
Process earnings: <ticker> <period>
```

Its leaf workers, the subagents under the main agent, are transcript-reader, model-updater and note-writer. The only one with the `Write` tool is note-writer. She remains responsible for verifying the draft.